When the first instruction to an agent is "add unit tests to this project", the project's files should already be in the container. Claude Managed Agents (beta) arranges this by cloning GitHub-hosted code into the session container during initialization, ahead of any agent execution. The developer requests that clone by attaching a resource of type `github_repository`, shown here with the Python SDK:

```python
import os

session = client.beta.sessions.create(
    agent=agent.id,
    environment_id=env_id,
    resources=[{
        "type": "github_repository",
        "url": "https://github.com/owner/repo",
        "authorization_token": os.environ["GITHUB_TOKEN"],
    }],
)
```